Tomás maintains an internal plugin at a game studio and wants to know whether it turns up in many separate working sessions, and whether those happen in Claude Code or in Cowork. A total of invocations cannot tell him, because one long session might account for many of them.

The Claude API's beta endpoint `GET /v1/organizations/analytics/plugins`, called with a `read:analytics` key, answers this in every row. The `claude_code_metrics` object and the `cowork_metrics` object each hold `distinct_session_plugin_used_count`, the number of distinct sessions of that product in which the plugin was invoked. An illustrative fragment:

```json
{
  "claude_code_metrics": { "distinct_session_plugin_used_count": 14 },
  "cowork_metrics": { "distinct_session_plugin_used_count": 3 }
}
```

His code must handle null as well as numbers. The count is null on aggregated rows where a distinct count cannot be computed, so a null should not be charted as zero sessions.